**Does Research mode use my Claude usage credits? It seems hungry.**

It does once you go past your plan's included limits. Usage credits are the pay-as-you-go funds available on the paid Claude plans Pro, Max and Ultra, and in Research mode they start to apply when your included usage has been exceeded. Your impression about consumption is reasonable: Research sessions may use tokens more quickly, since they involve multiple searches and comprehensive analysis. With credits enabled, any Research work you do beyond your included limits is billed at standard API rates, and you can follow that spending in Settings > Usage.